A Claude Enterprise reviewer who needs a project's metadata, details, or attachments can retrieve them through the Compliance API. A project here is a group of related chats that comes with custom instructions, knowledge base content, and attached files or text documents. No separate set of endpoints is needed for the new projects experience, where Claude carries out work in remote sessions. Both kinds are served by List projects, Get project details, List project attachments, and Get project document content.